OpenTelemetry email notifications let the admins of a Claude Console organization follow what happens to its destinations, the endpoints that receive spans from the Claude API. Admins can get an email about configuration: someone added a destination, or changed where it sends or what it sends. They can also get one about health: a destination's deliveries keep failing, or the API disabled it.